**Q: I'm new to administering Claude Tag. I opened the Add dialog on a channel's page to give Claude a skill, but the one I want isn't in the list, even though our organization has it. Am I looking in the wrong spot?**

You're in the right dialog, but its list is narrower than your organization's library. The **Plugins** and **Skills** tabs show the plugins and skills already on the **Skills and plugins** tab of **Claude's access**, at `claude.ai/admin-settings/claude-tag`. An Owner of your Claude organization can also search the rest of the organization's library from that dialog when it is opened on a workspace's page or a channel's page. If the skill is in the library, an Owner can look for it from the channel's page.